**Am I right that the Conquest MCP Server can make and change plans, not just look them up? And how many tools does it have overall?**

You are right. The Conquest MCP Server, which connects Conquest's financial advice engine to Claude, provides 21 tools in total. Two of them are for writing plans: `create_plan` for creating a plan and `update_plan` for updating one. Finding existing plans is handled by another pair, `list_plans` for listing and `search_plans` for searching. Creating plans is also one of the three uses named in the headline description of the Claude marketplace listing.